**How do I get the AppRole secret ID into the server pod with the Helm chart?**

*I've got a role ID and secret ID from HashiCorp Vault, but the config wants a file path and I don't know what path exists in the pod.*

The self-hosted Claude Managed Agents server Helm chart can mount the file from a Kubernetes Secret. First, store the secret ID in a Secret in the server's namespace, and put that Secret's name in the chart's `server.extensionFiles.secretName`. Every key in the Secret then appears as a file under `/run/cma-server/extension-files/`. With a key called `secret-id`, the `approle` block inside the server's `secret_store` settings becomes:

```yaml
  approle:
    role_id: <role-id>
    secret_id_file: /run/cma-server/extension-files/secret-id
```

If you name the key differently, change the last part of the `approle.secret_id_file` path to match it.